The `/stats` numbers in **Code** in standard Claude Desktop, where users sign in to claude.ai, cover more than the sessions that this mode lists. They also take in Code sessions from Claude Desktop on third-party (3P) and from Claude Code in the terminal. With the migration to Claude Enterprise off, the two desktop modes keep separate session lists, but both count usage by reading transcripts from a folder that all three write to. That shared transcript folder is `~/.claude/`.